**Balancing content quality against technical correctness**

How much should valid syntax count compared with a good answer when scoring generated code? That depends on the use case, and the balance can be shifted toward whichever side matters more. The starting point in the Claude Academy course "Claude with Google Cloud's Vertex AI" treats the two equally, by averaging the model grader's score (content quality) and the code grader's score (technical correctness) in Python:

```python
score = (model_score + syntax_score) / 2
```